**Q: How does the wage-hour-qa skill keep work for different legal matters separate, and does that apply to in-house teams?**

In the employment-legal plugin (anthropics/claude-for-legal), the skill tells Claude to check `## Matter workspaces` in the practice-level CLAUDE.md. Workspaces are disabled by default for in-house users, and practice-level context is then used. If they are enabled with no active matter, Claude is to ask which matter applies; the user says `practice-level` or runs:

```
/employment-legal:matter-workspace switch <slug>
```

Claude is to load the active matter's `matter.md` for matter-specific context and overrides, and write outputs to:

```
~/.claude/plugins/config/claude-for-legal/employment-legal/matters/<matter-slug>/
```

It is never to read another matter's files unless `Cross-matter context` is `on`.